**My cost calculator prices every Claude cache read at 10% of input. That's still right, isn't it?**

Not for every model. The price of a prompt caching read, as a share of the base input price, depends on which Claude model you call:

- **2.5%:** Claude Fable 5.2, Claude Mythos 5.2, Claude Fable 5.1, Claude Mythos 5.1
- **5%:** Claude Opus 5.6, Claude Opus 5.5, Claude Sonnet 5.6, Claude Sonnet 5.5
- **10%:** other models, such as Claude Opus 5

Claude Opus 5 reads cost $0.50 per million tokens on a $5 input price. Claude Opus 5.6 works out to $0.20, which is 5% of $4, so your calculator needs a rate per model.